A plant manager's order system has been reshaped over the years to suit his company, and its records no longer look like a fresh installation's. He doubts an assistant that expects the default layout will read it correctly.

His system is Oracle NetSuite, one of four connectors supported by the Claude for Manufacturing plugin. The plugin's `onboarding` skill tells Claude not to assume a connector's standard schema, and to check what it actually returns for this account. It singles out NetSuite as heavily customised per customer. During the Systems step, Claude is therefore to read back the record types and a sample of the fields that actually came through. The manager sees the shape of his own account rather than a generic one. This remains a reachability and shape check, and no business data is pulled in this step.